"If Claude can't edit anything, is hooking it up to our tracker even worth the effort?" Priyanka, an operations director, put this to her administrator after hearing that the first rollout would only let Claude look at the system.

In Claude Enterprise, a connector links Claude to another application, and read-only depth lets Claude see that system without changing it. Read access is useful immediately, because fetch and search create real value on their own: Claude can fetch a document, search the tracker or read a dashboard, so her team no longer pastes that material into conversations.

There is a second benefit for Priyanka's company. Starting read-only avoids the question of what Claude is allowed to change in its systems, and it gives the organization time to learn what members actually do with the new reach.